The flags that Claude adds to a correlation matrix in the Claude app (web or desktop at claude.ai) mark patterns worth checking, and they are only a starting point. A striking cell can reflect a real relationship, a confound (another factor behind the apparent link), or a quirk of this particular sample. The chart makes all three look the same. Follow-up prompts, such as splitting a scatter plot by a third variable, are how the user works out which one applies, and the user decides what holds up.